**Import as my own** is the choice that completes a Claude Desktop on third-party (3P) zip import that brought only sessions, or whose last screen said memory and project files weren't imported. The user imports the same file again, clicks **Import** on the **Review** step even when it shows **Nothing new to import**, and then clicks **Import as my own** when asked. If the app never asks, or **Continue** can't be clicked on the step before **Review**, both devices need version 4.23118.0 or later and a new export.